To keep the setup simple, a developer mounted the entire test folder into the container where his Claude-powered data-migration agent runs. The folder includes the expected outputs and the scoring rubric.

Those files have to move. When hill-climbing on an eval, reference answers, rubrics and expected outputs live only in the grader, the component that scores results. The model under test must have no route to them from its context. The routes to close are:

- the system prompt
- a tool result the model can read
- a file its code-execution or bash tool can open
- a fixture its container mounts

Here the mount is the leak. The developer should mount only the inputs the agent needs and leave the answers and rubric with the grader.